**Q: After I send a tool result back to Claude, how does the loop know it's finished, and where's the answer?**

Check the stop reason. The Claude Cookbook recipe "Creating a customer service agent with client-side tools" (April 3, 2024; `anthropic` Python SDK, model set to `claude-opus-5-5`) has a function, `chatbot_interaction`, that keeps running tools under `while response.stop_reason == "tool_use":`. In the sample cancellation, once the `cancel_order` result went back, Claude's next response had the stop reason `end_turn` and contained a single text block confirming that order O1 was cancelled. The loop ended there, and the function printed and returned that text:

```python
final_response = next(
    (block.text for block in response.content if hasattr(block, "text")),
    None,
)
print(f"\nFinal Response: {final_response}")
return final_response
```

If no block has text, this code yields `None`.